Gift guides in October prepare for a November–December peak, and clearance content in May/June prepares for a summer lull. A flash sale in early July is raised as a possibility to consider, aimed at bringing in traffic while business is slow. This ahead-of-season timing is laid out for a sample vintage clothing boutique under the heading "Seasonal opportunity", in the retail boutique example that ships with the content-strategy skill of Anthropic's Small Business plugin.